**With a 1M-token window on Claude Opus 4.6, I figure token count is the only thing to watch when I stuff scanned reports into one request on Agent Platform. Correct?**

There is a second limit to track. Agent Platform caps request payloads at 30 MB, and the cap applies to requests sent to Claude Models on Google Cloud (Google managed). Claude Opus 4.6 does have a 1M-token context window on that offering, but a request carrying large documents or many images might hit 30 MB while it is still under the token limit. For a batch of scanned reports, check the size of the request payload as well as its token count.